**Q: I've swapped `Anthropic()` for the Google Cloud client in Python. Do I now need to learn a different set of methods?**

No. On Claude Models on Google Cloud (Anthropic managed), the Anthropic-operated Claude API reached through a Google Cloud project, construction is the platform-specific step:

```python
from anthropic import AnthropicGoogleCloud

client = AnthropicGoogleCloud()
```

From there you call `client` as you would the standard `Anthropic()` client. Methods such as `client.messages.create(...)` and those under `client.beta.sessions.*` keep their names. The same principle applies to this platform's clients in the other SDK languages, all of which are in beta.

One condition remains: the platform has per-feature limits. A familiar method name doesn't prove that a feature is available here, so check availability for each feature you depend on.